**Page size when listing a service account's workspaces**

*Q: I'm new to this API. One of our service accounts is in lots of workspaces, and I seem to get only around 20 back. How do I fetch more, and can I ask for 500 at once?*

Twenty is the default page size. The Claude API's List Workspaces For Service Account endpoint (`GET /v1/organizations/service_accounts/{service_account_id}/workspaces`) takes two optional query parameters for pagination. `limit` sets the number of results per page, with a default of 20, a minimum of 1 and a maximum of 100, so 500 is out of range. `page` takes an opaque cursor, meaning a value you copy unchanged from the `next_page` field of a previous response. Set `limit` as high as 100, then pass each `next_page` value as `page` to continue.